The current terms on the Verification Portal's **Enterprise Frontier Safeguards** card apply to two kinds of use: the company's own use of Enterprise Frontier Safeguards (EFS) and use by its customers. A company setting up to offer EFS on Claude Platform accepts them there if it hasn't yet, then follows the card's setup steps until they lead to the Claude Console. Any other terms card shown in the portal concerns separate terms.